**Q: sentry-autofix login, Sentry approval screen. Which boxes?**

For the vault credential in the sentry-autofix quickstart (Claude Managed Agents, anthropics/claude-quickstarts), leave only **Inspect Issues & Events** and **Seer** checked. This is the second of the two Sentry authorizations, the one that `npm run sentry-login` starts for webhook-started sessions, and it is separate from the Claude Code plugin's sign-in. The `sentry-login` helper requests three of the five scopes the server offers: `org:read`, `project:write`, and `event:write`. It also refuses to store a token that reports a scope outside those three, so a broader token does not get written to the Anthropic vault.